**Where feature controllers come from in the Zoom Windows SDK**

To work with audio or chat in a meeting, a C++ application on the Zoom Meeting SDK for Windows asks its meeting service object for the matching controller. In the Zoom plugin's zoom-meeting-sdk-windows skill that object is the `meetingService` pointer. Chat comes back as an `IMeetingChatController*` from `GetMeetingChatController()`, and audio as an `IMeetingAudioController*` from `GetMeetingAudioController()`.

```cpp
IMeetingChatController* chatCtrl = meetingService->GetMeetingChatController();
IMeetingAudioController* audioCtrl = meetingService->GetMeetingAudioController();
```